**A friend who writes Skills made me one for lesson planning. I'm a teacher on claude.ai Pro. What format does it have to be in, and is my plan good enough?**

Pro qualifies. Custom Agent Skills, which are packaged instructions that Claude applies when they fit your request, can be added on claude.ai with a Pro, Max, Ultra, Team or Enterprise plan. The plan isn't the only condition: code execution must be enabled too.

As for format, claude.ai takes custom Skills as zip file uploads, and every Skill needs a `SKILL.md` file. Since you didn't create this Skill and it didn't come from Anthropic, review all of its files before using it. A malicious Skill can direct Claude to run code that doesn't match its stated purpose.